**Q: I keep seeing both `room_control` and `room_controls` in Zoom Rooms scope lists. Are these listed for different endpoints, or am I misreading them?**

You are reading them correctly, and they belong to different endpoints. The partner-built Zoom plugin in Anthropic's knowledge-work-plugins repository has a granular OAuth scopes reference that lists both names:

```
Use Zoom Room controls
  zoom_rooms:update:room_control:admin
  zoom_rooms:update:room_control:master

Update E911 digital signage
  zoom_rooms:update:room_controls:admin
  zoom_rooms:update:room_controls:master
```

The singular `room_control` goes with Use Zoom Room controls, even though that endpoint's name is plural. The plural `room_controls` goes with Update E911 digital signage. Both use the `update` action and both come in `:admin` and `:master` variants, so the trailing "s" is the only difference.